`ai-companion.md`, the Zoom AI Companion API reference in the rest-api skill of the Zoom plugin for Claude, states its own intended use: endpoint discovery and inventory. It separates that role from the skill's `../examples/` folder, which it says is for orchestration patterns and should not be treated as the canonical source of path names. The plugin is part of Anthropic's knowledge-work-plugins repository.